A game studio's programmers work in Perforce, where their files stay read-only until someone opens them for editing. One programmer wants Claude Code to respect that step instead of overwriting read-only files, and has been reminding Claude by hand at the start of every session.

Claude Code has a setting for exactly this. Set the environment variable `CLAUDE_CODE_PERFORCE_MODE` to `1`:

```
CLAUDE_CODE_PERFORCE_MODE=1
```

With it on, three Claude Code tools change their behavior: Edit, Write, and NotebookEdit. Each of them refuses to modify a read-only file in the Perforce workspace, and the refusal tells Claude to run `p4 edit` on the file first. The programmer's manual reminder is no longer needed.